Late on a Friday, a freelance mobile developer called Ines reports only that "the Zoom part of the app crashes." She has logs, screenshots and thousands of lines of code, and she wonders how much of it she will have to hand over to get help.

The `/debug-zoom` skill in the Zoom plugin for Claude, a partner-built plugin in the anthropics/knowledge-work-plugins repository, keeps the request small. Once the first step has identified the failing layer (such as auth, webhook or SDK init), step 2 tells Claude to ask for the minimum missing evidence. The skill names five kinds: the exact error, the platform, the request/response, the event payload, or the code path.

The instruction covers only what is missing. Ines gave neither the exact error nor the platform in her report, so both are among the things the skill has Claude ask for.